The Phone troubleshooting guide in the Zoom Plugin, a partner-built Claude plugin, has an entry for the case where OAuth works but Zoom Phone API calls fail with 401 or 403. It gives three checks. The required scopes must be present and the app must have been re-authorized. The access token must be current, which means the refresh flow works. The right app type and account context must be in use.